Claude Cowork may respond to the first prompt of a market sizing task with questions. These can cover the market focus, the geographic scope, the time horizon and any existing assumptions. Claude then builds a plan that the user can review in the sidebar. The questions and the plan help it produce more targeted, finished analysis with less back-and-forth.